An MCP (Model Context Protocol) client that can talk to both newer and older servers over stdio has to learn which kind it just started as a subprocess. Older, legacy servers expect an `initialize` handshake, while modern servers rely on per-request metadata. The 2026-07-28 specification says that such a dual-support client SHOULD settle the question first, ahead of every other request, and the probe it sends for this purpose is `server/discover`.